**Syncing with `updated_at[gte]` on List Review Cases**

`updated_at[gte]` is the at-or-after filter used to sync compliance review cases from the Claude API's beta endpoint `GET /v1/compliance/review/cases`. Send it the largest `updated_at` you have stored, along with `order_by=updated_at` and `order=asc`. The results contain new cases, newly closed cases and cases with a new notice. Go through all pages, match each result to your records by `id`, and save the new largest `updated_at` only once the last page is done.

```bash
curl -G https://api.anthropic.com/v1/compliance/review/cases \
    --data-urlencode "updated_at[gte]=$LAST_UPDATED_AT" \
    --data-urlencode 'order_by=updated_at' \
    --data-urlencode 'order=asc' \
    -H 'anthropic-version: 2026-10-21' \
    -H "Authorization: Bearer $ANTHROPIC_API_KEY"
```